`recording:read` and `recording:write` are the two required scopes for Zoom cloud recordings listed in the REST API recordings reference of the Zoom plugin, part of Anthropic's knowledge-work-plugins repository. The `recording:read` scope is for viewing or downloading recordings. The `recording:write` scope is for deleting them.